The Fibery plugin for Claude, listed in the marketplace on claude.com, names a wide spread of processes it can get running in Fibery. Its listing describes the range as "from sales and OKRs to repair orders, production queues and volunteer programs." OKRs are objectives and key results. These five examples sit alongside the listing's statement that the plugin works for a company, team, shop or club whose user describes how it operates.